`small-business/shared/gmail-inbox-traps.md` is a file in Anthropic's Small Business plugin, kept in the GitHub repository anthropics/knowledge-work-plugins. Titled "Gmail inbox traps", it documents three things that make a mail-reading skill report something confidently wrong or leak something it should not. The first is a label query by ID that silently returns nothing. The second is an inbox made up mostly of machine-sent mail. The third is the reproduction of authentication codes outside the inbox.